The cold-start-interview skill in the employment-legal plugin (Anthropic's claude-for-legal repository) gives non-lawyers without regular attorney access directions for finding a lawyer. It points first to the professional regulator, because most offer a referral service as the fastest starting point: the state bar in the US, the SRA or Bar Standards Board in England & Wales, and the Law Society in Scotland, Northern Ireland, Ireland, Canada and Australia. For small businesses it names local law school clinics and equivalents like SCORE mentors in the US. For individuals it names legal aid organizations.